Validate Plugin Marketplace Archive is an endpoint of Anthropic's Plugins API, which serves only Claude Enterprise organizations without HIPAA readiness enabled. A caller uploads a `.zip` of a plugin marketplace directory to `POST /v1/organizations/plugin_marketplaces/validate_archive`, and the endpoint checks whether that marketplace would synchronize into claude.ai. The marketplace is neither connected nor stored by the check.

```bash
curl https://api.anthropic.com/v1/organizations/plugin_marketplaces/validate_archive \
    -H 'Content-Type: multipart/form-data' \
    -H 'anthropic-version: 2026-10-21' \
    -H "Authorization: Bearer $ANTHROPIC_API_KEY" \
    -F 'archive=@/path/to/archive'
```